During onboarding at a company that makes a camping checklist generator, a new developer mixes up two questions: where Claude runs, and whether data is kept afterward. She asks if picking a location for model calls rules out the no-retention option.

It doesn't. Location is the job of data residency on Claude Platform: inference geo (the `inference_geo` parameter, on Claude 4.6 and later models) sets where the model runs, and workspace geo sets where data is stored at rest. Data residency is eligible for zero data retention (ZDR).

The eligibility carries one qualification: restrictions apply to Covered Models. A model's support for `inference_geo` therefore doesn't answer the ZDR question alone. Before relying on both together, she should check whether the model that the app calls is a Covered Model and what restrictions come with that.